`hooks/stop-hook.sh`, the stop hook of the ralph-loop Claude Code plugin, updates the `iteration` field of its state file atomically. It does not edit `.claude/ralph-loop.local.md` in place; it writes the changed contents to a temp file named `${RALPH_STATE_FILE}.tmp.$$` and then moves that file over the original with `mv`.

```bash
NEXT_ITERATION=$((ITERATION + 1))

TEMP_FILE="${RALPH_STATE_FILE}.tmp.$$"
sed "s/^iteration: .*/iteration: $NEXT_ITERATION/" "$RALPH_STATE_FILE" > "$TEMP_FILE"
mv "$TEMP_FILE" "$RALPH_STATE_FILE"
```